A developer is adding long-term recall to a recipe-planning agent and writing the cleanup routine for when a user closes an account. He assumes that conversations vanish once a session finishes, and he has also heard of zero data retention (ZDR) and wonders whether it covers this feature.

The recall comes from memory stores, the beta Claude Managed Agents feature that keeps text documents across sessions. It is not eligible for ZDR, with one exception: self-hosted Managed Agents under Legacy ZDR.

His assumption about conversations needs correcting too. Sessions are stateful resources, and their transcripts persist until the developer deletes them. The agent starting each new session with a fresh context doesn't mean the earlier transcript was removed. His account-closing routine therefore needs an explicit step that deletes the user's transcripts, since ending a session leaves them in place.